# Briefing: the June 9, 2026 Claude Managed Agents release

**What did Anthropic announce?**
On June 9, 2026, Anthropic's changelog carried an entry titled "Run Claude Managed Agents on a schedule." It introduced scheduled deployments, which run an agent on a cron schedule (a rule that sets repeating run times).

**What was the release status, and for which accounts?**
Scheduled deployments launched in public beta. The entry lists the account type as API.

**Which jobs does Anthropic have in mind?**
Recurring ones. The company suggests a nightly data sync, a weekly compliance scan, or a daily digest as uses for a scheduled deployment.

**Is a deployment locked to its schedule once created?**
No. A developer can pause, resume, or archive a Claude Managed Agents scheduled deployment at any time. Extra runs can also be triggered on demand. A team running a nightly data sync could, for instance, start an additional sync in the afternoon or pause the deployment for a while.

**Did anything else ship in that release?**
Yes, vaults gained the ability to hold environment variable credentials. An environment variable is a named value passed to a program when it runs, and some tools read their credentials from one. With such credentials stored in a vault, Claude Managed Agents agents can use command-line interfaces (CLIs), software development kits (SDKs), and other services that authenticate through environment variables.

**How might the two changes be used together?**
An agent that builds a daily digest may depend on an SDK that authenticates through an environment variable. The scheduled deployment would run that agent each day, and a vault would hold the SDK's credential.